**Certificate imported on Windows, errors still appearing**

A help-desk technician at a logistics company imported the inspecting proxy's root certificate into a dispatcher's personal certificate store. Claude Desktop on 3P (third-party inference) still shows certificate errors on that PC.

The location is wrong. A proxy that performs TLS interception presents its own certificate authority, and Claude Desktop trusts the operating system's certificate store. On Windows the root belongs in the computer's store, not in a user's own store. The fix has two parts:

1. Install the proxy authority's root certificate in the computer's (Local Machine) **Trusted Root Certification Authorities** store.
2. Exit Claude from the system tray and open it again.

The technician repeats the import under Local Machine, exits Claude from its tray icon, and starts it again on the dispatcher's PC.